**Why users still have the old copy of a Claude Code plugin after a push**

The author has pushed new commits, yet people who added the plugin's marketplace from its repository still run the earlier code. When they try `claude plugin update`, the reply is `<name> is already at the latest version (1.0.0).` A marketplace here is the JSON catalog that lists the Claude Code plugin. The cause is a `version` value in `plugin.json` that was set and then left the same across those commits. An author who sets `version` has to increment it on every release.